Claude Code should run on its latest version when it is used with Claude in Amazon Bedrock, the service that offers Claude through the Messages API on the `bedrock-mantle` endpoint, on AWS-managed infrastructure. One terminal command performs the upgrade from an older installation:

```bash
claude update
```